One item is cached and two are not stored when a Claude Platform request asks for JSON in a fixed shape. The cached item is the JSON schema, held for up to 24 hours counted from its last use. The two unstored items are the prompt and the output that Claude generates. These are the retention terms of structured outputs, whose zero data retention (ZDR) eligibility is "qualified," with the added condition that Covered Models are subject to restrictions.